Two sentences after every client contact is what a law school clinic student is asked to write for the communications log; formatting the entry and appending it are left to the skill. That skill operates at the level of a single case, so it makes little use of the plugin's CLAUDE.md configuration file. This deliberately light design belongs to `/client-comms-log`, a skill in Anthropic's legal-clinic plugin on GitHub (anthropics/claude-for-legal).